**How high can `max_tokens` go on Claude Sonnet 5.6? At `max` effort it hit my limit before it got to the answer.**

Up to 128,000 tokens. What you saw happens because thinking counts toward `max_tokens` (`maxTokens` in Java and PHP, `MaxTokens` in C# and Go), and adaptive thinking is always on in Claude Sonnet 5.6. The model can reach the limit before it answers, especially at `max` effort.

Raising the limit is one fix, and with a large limit you should stream the response.

The other fix is to lower effort, the `output_config.effort` setting that mainly controls how much the model thinks. On Claude Sonnet 5.6, try `high` and `xhigh` before `max`, which can use many more tokens for no gain.